**Q: How do I run my own code once my Windows app is inside a Zoom meeting, and again when the meeting is over?**

Use stored callbacks inside `onMeetingStatusChanged`, the listener method that fires when the meeting status changes. The example in the Zoom plugin's Windows Meeting SDK guide calls `onInMeetingCallback()` on `MEETING_STATUS_INMEETING` and `onMeetingEnded()` on `MEETING_STATUS_ENDED`. Each callback is checked for null first, so it runs only if it has been set. With the log lines omitted, the two cases look like this:

```cpp
case MEETING_STATUS_INMEETING:
    if (onInMeetingCallback) {
        onInMeetingCallback();  // Trigger custom logic
    }
    break;
case MEETING_STATUS_ENDED:
    if (onMeetingEnded) {
        onMeetingEnded();  // Trigger custom logic
    }
    break;
```